**I run a small online shop and some of my products keep getting disapproved in Google Merchant Center. Is there anything for Claude that could help me work out why?**

Yes. The Claude marketplace on claude.com lists a plugin called Google Merchant Center - Automations.app, and diagnosing disapprovals is one of the jobs that its listing names. The listing says the plugin also audits product feeds, diagnoses missing free-listing visibility, and prioritizes fixes in three areas: catalog, shipping and promotions. It works from one of two inputs, according to the listing: exports from Merchant Center or authorized read-only reports. For your disapproved products, that means starting from an export or a read-only report that you have authorized.